A communications intern at a food bank has finished an article but cannot settle on a title. She wants several patterns to try.

The `content-creation` skill in Anthropic's marketing plugin, in the knowledge-work-plugins GitHub repository, supplies seven headline formulas with bracketed slots to fill in:

1. "How to [achieve result] [without common obstacle]"
2. "[Number] [adjective] ways to [achieve result]"
3. "Why [common belief] is wrong (and what to do instead)"
4. "The [adjective] guide to [topic]"
5. "[Do this], not [that]"
6. "What [impressive result] taught us about [topic]"
7. "[topic]: what [audience] needs to know in [year]"

Each formula comes with a worked example. The second is illustrated by "7 Proven Ways to Reduce Customer Churn", and the fifth by "Build a Community, Not Just an Audience". The intern can put her own topic, result and audience into several formulas and compare the drafts.